**`multiagent` in `anthropic_beta_bedrock_agent`**

`multiagent` is the multiagent orchestration configuration exposed by `anthropic_beta_bedrock_agent`, the Anthropic Terraform provider's data source for a Managed Agents agent on Amazon Bedrock. It is null when the agent is single-threaded. Its only nested attribute is the read-only `coordinator`, and that object's `agents` list names the agents the coordinator may spawn as session threads. Every agent in the list is resolved to a specific version.

```
multiagent.coordinator         (Attributes)
multiagent.coordinator.agents  (Attributes List)
```